**Q: Just added an `@mcp.prompt()` function to my Python MCP server. I still have Claude Code open from earlier. How do I get to the new prompt?**

Start a new Claude Code session after adding a prompt to your MCP server. In the new session, type `/` to open the list of commands, pick the prompt from the list, and type the argument's value after it.

For instance, if the server was connected under the name `rooms` and your new function is `book_team_meeting`, look for `/rooms:book_team_meeting (MCP)`. Pressing Tab on it fills in the full name, and you add the date before pressing Enter:

```plaintext
/mcp__rooms__book_team_meeting 2027-03-01
```